A Claude Code cloud session that you start yourself can work in any repository your `gh` token has access to, with no Claude GitHub App involved, if Anthropic holds a copy of that token. The copy is stored in encrypted form alongside your claude.ai account and serves your cloud sessions until the token expires or you remove it. Claude Code hands the GitHub CLI token over at one specific moment: when you confirm the prompt shown by `/web-setup` in the Claude Code CLI.